Teams that prefer not to configure Workload Identity Federation can still deploy MCP tunnels, a Claude Platform research preview, on Kubernetes. They create the tunnel in the Claude Console and take its token and domain from there. Anthropic's Helm chart (version 2.1.0) then goes without three things: API calls, the setup component that automates credentials, and the CronJob that renews the server certificate. This manual provisioning mode is selected in `values.yaml` with `setup.enabled`:

```yaml
setup:
  enabled: false
```